One configuration value can name the same model on five of its seven platforms, and a setup that also targets Amazon Bedrock needs separate entries. For the legacy model Claude Opus 5, a lookup table has three rows:

| Where the call goes | ID to send |
| :---- | :---- |
| Amazon Bedrock | `anthropic.claude-opus-5` |
| Amazon Bedrock (bedrock-runtime) | `global.anthropic.claude-opus-5` |
| Every other platform | `claude-opus-5` |

Claude Platform on AWS falls in the last row, despite running under the AWS name.